**Q: A coworker sent me a link to some MCP server that pulls in web content and said to just add it to Claude Code. Any reason not to?**

Check that you trust it first. An MCP (Model Context Protocol) server gives Claude Code access to tools, databases, and APIs, and each one should be verified as trustworthy before you connect it. The server your coworker suggested falls into the category that needs particular care: servers that fetch external content can expose you to prompt injection risk. If you want a starting point with reviewed options, the Anthropic Directory at claude.ai/directory lists reviewed connectors, and any remote server there can be added to Claude Code with `claude mcp add`.